A readiness policy for the Zoom Probe SDK sets the thresholds that turn diagnostic outcomes into `allow`, `warn` or `block`. The probe-sdk skill in the Zoom plugin for Claude advises keeping the policy product-specific and versioned, and gives this example of a version label:

```text
policy_version=2026-02
```

It also advises defining explicit thresholds per output signal for network, audio and video outcomes.